During code review, Ines spots that a colleague's Zoom chat bot finishes generating a long sales report before it answers the incoming request. She wants a concrete reason to ask for a change.

The Zoom plugin for Claude supplies one. Its Team Chat samples reference notes that some samples may use deprecated patterns, and it lists synchronous webhook processing among them because it may time out:

```javascript
// Synchronous webhook processing (may timeout)
app.post('/webhook', async (req, res) => {
  await longRunningProcess();
  res.status(200).json({ success: true });
});
```

The recommended replacement reverses the order. The 200 response goes out first, and the slow work runs afterward with its errors logged:

```javascript
// Async processing
app.post('/webhook', (req, res) => {
  res.status(200).json({ success: true });
  longRunningProcess().catch(console.error);
});
```

Ines can suggest dropping `async` and `await` from the handler and moving the response line to the top.